A research software engineer remembers being able to choose Fable 5 when picking an advisor model in Claude Code, then finding it gone from the list. She has been using a different advisor since and wants to know whether Fable 5 can be chosen again.

It can, under a condition. Claude Code 2.1.232 (August 13, 2026) offered Fable 5 as an advisor in `/advisor` again for organizations with Fable access. Consent to usage credits is set up through a separate command:

```
/model fable
```

Provided her organization has Fable access and `claude --version` reports 2.1.232 or later, she sets up the usage-credits consent with `/model fable` and then opens `/advisor` to select Fable 5.